**Does the archive response tell me how the agent was configured?**

*After archiving a session I'd like to log which model and system prompt it used. I figured the response only has an agent ID and I'd need another request.*

The response has more than the ID. The session returned by Archive Session in the Claude API's Managed Agents beta includes an `agent` object with the agent's configuration: `id` (prefixed `agent_`), `name`, `description`, `execution_identity`, `mcp_servers`, `model`, `multiagent`, `skills`, `system`, `tools`, `type` and `version`. The system prompt is in `system`. The `model` value is itself an object:

```json
"model": {
  "id": "claude-opus-5-5",
  "effort": { "type": "low" },
  "inference_geo": "inference_geo",
  "speed": "standard"
}
```

Read the model name from `agent.model.id`.